**When a paused agent works again without an unpause**

An agent that you paused on a self-hosted Claude Managed Agents server can return to work though nobody sent an unpause request. Suppose the backup dates from the morning and you paused the agent in the afternoon: going back to that backup loses the pause. Forced stops issued after the backup disappear in the same way. The event behind this is a database restore.